A car-rental company's counter assistant sends a fixed fleet handbook followed by a short note on today's available vehicles. The team wants to decide exactly which piece gets reused, and their current single switch makes that choice for them.

That switch is the top-level `cache_control` of Claude API prompt caching, which auto-caches the last cacheable block in the request. Fine-grained control calls for manual cache control: `cache_control` is attached to the specific content block instead. With the TypeScript SDK, the marker sits on the handbook:

```typescript
const response = await client.messages.create({
  model: "claude-opus-5-6",
  max_tokens: 16000,
  system: [
    { type: "text", text: fleetHandbook, cache_control: { type: "ephemeral" } },
  ],
  messages: [{ role: "user", content: todaysVehicles + "\nWhich van seats nine?" }],
});
```

The changing note comes after the handbook because caching is a prefix match, where a changed byte invalidates everything following it. The default time-to-live is 5 minutes.